**Q: My Claude Code hook prints valid JSON and exits 0, but nothing happens. I've checked the JSON three times. What am I missing?**

Check what else lands on stdout. A Claude Code hook that returns JSON should print the JSON object and nothing more. For a hook that isn't async (one that doesn't run in the background), any other text on stdout keeps Claude Code from reading the object as JSON, so your fields have no effect even though the object itself is valid.

The extra text may not come from your script at all. A line that your shell profile echoes at startup also ends up on stdout and causes the same failure. Find any such output, whether from the script or the profile, and silence it so the object stands alone.